A Compose file that passes every service and setting rule can still leave a Claude Enterprise MCP tunnel ineligible for a change without a gap. Ask two more questions about the single Docker Compose host. First, is the tunnel already at its maximum number of tunnel clients? It must be under that tunnel client limit. Second, do the MCP servers depend on the Docker network of the project now running? They must not, since the second project that takes over gets a separate network. A yes to either question leaves the ordinary deployment, with its gap in new requests.